The /draft-response skill of Anthropic's customer-support plugin ends its workflow by having Claude offer iterations once the draft has been presented. Claude can offer to adjust the tone (more formal, more casual, more empathetic or more direct), to add or remove specific points, or to make the reply shorter or longer. It can also offer a version for a different stakeholder, the internal escalation note, or a follow-up message to send after a number of days without a response.